# What happens to values left out: three write endpoints in the Claude API beta

Several organization endpoints in the Claude API beta reference use `POST` to change settings, yet they differ in how much one request touches. The IP allowlist and the Google-managed project data controls treat omissions in opposite ways.

| Endpoint | What one request does | Omitted items |
|---|---|---|
| Replace IP Allowlist | Replaces the list with a new one in one atomic write | Ranges left out are removed |
| Update Google-Managed Project Data Controls | Turns a control on or off, or changes the key or bucket set for a region | Controls and regions left out stay as they are |

**Full replacement.** `POST /v1/organizations/ip_allowlist` writes a whole new list, so any range that should survive has to appear in the request. The current contents are available from `GET /v1/organizations/ip_allowlist` (Get IP Allowlist), which returns the allowlist along with whether it is enforced. The replace call does not turn enforcement on or off.

**Partial update.** `POST /v1/organizations/providers/google/projects/{project_number}/data_controls` changes what the request names. A request that deals with one region leaves the other regions and the unmentioned controls unchanged.

**One group per call.** Set Workspace Rate Limits narrows its target through the path: `POST /v1/organizations/workspaces/{workspace_id}/rate_limits/{rate_limit_id}` sets or clears rate-limit overrides for one rate-limit group in a workspace. A workspace's rate limits can be listed with `GET /v1/organizations/workspaces/{workspace_id}/rate_limits`.